A sales-email assistant has split its customers across two workspaces on the Claude API. Smoke tests pass and the logs are clean, so the developer concludes that each workspace keeps data for the intended time.

Clean logs prove nothing here, because an incorrect retention setting produces no error. Someone has to look at the setting itself before customers eligible for zero data retention (ZDR) are moved.

An organization admin opens the Data retention page in the Claude Console at `platform.claude.com/data-controls/retention`. If a dropdown menu appears at the top, the admin selects each workspace in turn and confirms two things:

- The workspace for ineligible end customers shows standard (30-day) data retention.
- The workspace for eligible end customers does not.

The same review applies on Claude Platform on AWS and Claude Models on Google Cloud (Anthropic managed). If the eligible customers' workspace has standard retention, the company contacts its account team.